# Design note: what `ttl_hours` governs in a Claude apps gateway

`ttl_hours` is the session lifetime on a Claude apps gateway, the service through which developers sign in from Claude Code using an identity provider (IdP). The value affects three operational situations, and they pull in different directions.

**Riding out IdP downtime.** While the IdP is unavailable, nobody can log in, but sessions that already exist work until `ttl_hours` runs out. Refresh attempts are told to try again and succeed after the IdP returns. An IdP that is often down for maintenance argues for a longer lifetime.

**Removing one person.** Offboarding happens in the IdP: disable the developer and revoke their refresh token. If the IdP then rejects the next refresh, the session is over within `ttl_hours`. A longer lifetime therefore widens the window in which an offboarded developer may still have access.

**Retiring a signing secret.** A rotation that preserves sessions takes three rolls of the deployment. First, `session.jwt_secret` becomes an array with the old secret ahead of the new one. After all replicas have restarted, the order flips, so fresh tokens use the new secret while earlier tokens continue to verify. After the second full restart, the operator waits `ttl_hours` plus a margin, drops the old secret and rolls once more. A longer lifetime lengthens that wait.

One procedure does not involve waiting out the lifetime. To send all users back to sign-in at once, revoke refresh tokens in the IdP, then swap the whole `session.jwt_secret` value for a new secret and roll the deployment.